**Grouping diagrams by step without filename tricks**

A chemistry homework helper shows students the plots from each stage of a solution. To sort them, the developer makes Claude prefix filenames with `step1_`, `step2_`, and so on.

Claude's code execution tool already groups files by command. Every `bash_code_execution` call (the shell sub-tool) starts with its own new, empty directory, exposed as `$OUTPUT_DIR`. When the command completes, the files at that directory's top level are captured and returned as `file_id` entries in that result's `content` list. Given a Messages API `response` in the Python SDK:

```python
groups = {}
for item in response.content:
    if item.type == "bash_code_execution_tool_result":
        result = item.content
        if result.type == "bash_code_execution_result":
            groups[item.tool_use_id] = [f.file_id for f in result.content]
```

Each group holds one command's files, downloadable with the Files API. Files saved elsewhere, including subfolders, are not captured.